**Q: I'm reviewing how the Small Business plugin's growth-pulse skill handles failures. What is Claude forbidden to do when a connector breaks?**

Two things. The output template for this skill in Anthropic's plugin states: "Never surface a connector error mid-brief, and never let a missing source silently remove a section without a word." A connector is a link to an outside tool such as HubSpot, and the brief is the one-page report. An error from that link must not interrupt the body of the report, and a section lost to missing data must not vanish unexplained. Claude instead names the unavailable source once, at the bottom, along with what would fix it.